A developer of a screenwriting tool keeps guessing at backup models for refused requests, and the Claude API keeps answering that the chosen entry "is not a valid fallback target."

Guessing isn't needed. In server-side fallback, the beta feature that retries a refused request on another model, the permitted fallback models are listed on the requested model. Retrieve the model with the beta `server-side-fallback-2026-07-01` and read its `allowed_fallback_models` field:

```text
GET /v1/models/{model}
```

Replace `{model}` with the model the tool requests, such as `claude-opus-5-6`, and name one of the permitted models in `fallbacks`. The 400 `invalid_request_error` appears when an entry names a model outside that list, the requested model itself, or a model that the developer can't access. Some models, such as Claude Haiku 5.5, have no fallback models; for those, remove `fallbacks` and retry in the client.